**Where the money went in a cached retail conversation**

Every additional turn reads the cached prefix again, and on one measured workload those turns and re-reads determined the bill while the phrasing of the prompt did not. The changes that cut spend were setting effort to `low` and replacing Claude Opus 5 with Claude Sonnet 5, each backed by its predicted mechanism appearing in usage data. The finding is specific to that workload, Anthropic's tau2-bench retail runs, searched with the Claude API skill's `hillclimb` command.